A marketing manager owns an analytics subscription and hopes the legal team's tracker will end it for him, or at least tell him whether it's worth keeping. He also notices that another of his contracts shows no renewal date.

The renewal-tracker skill in the commercial-legal plugin of Anthropic's claude-for-legal repository states its limits. It does not cancel contracts; it tells the team when to decide. It does not decide whether to renew; it surfaces the deadline and the business owner, who in this case is him.

The blank date has an explanation too. The skill does not read contracts to find renewal dates, because that happens at review time. A contract that appears in the renewal register without a renewal date was added manually, and someone needs to fill in the gap.